**Q: I assumed that once my Python MCP tool assembles its own `CallToolResult`, there's no way to tell the SDK what shape the structured data has. Is that right?**

No, the return annotation can carry both pieces of information. In the Python SDK for the Model Context Protocol (MCP), write it with `Annotated`:

```python
@mcp.tool(title="Get Weather Forecast", annotations=WEATHER_TOOL_ANNOTATIONS)
async def get_forecast(
    latitude: Annotated[float, Field(ge=-90, le=90, description="Latitude of the location")],
    longitude: Annotated[float, Field(ge=-180, le=180, description="Longitude of the location")],
) -> Annotated[CallToolResult, Forecast]:
```

`Annotated[CallToolResult, Forecast]` tells the SDK two things: the tool constructs its own `CallToolResult`, and the Pydantic model `Forecast` describes the structured content inside it. The SDK turns `Forecast` into the tool's output schema, which tells clients what shape of data to expect. The signature is from the MCP weather server tutorial, which requires Python MCP SDK 2.4.0 or higher.